**Q: As an admin, can I stop Claude from driving iOS simulators while developers keep using the simulator pane by hand? And could they just switch it back on?**

The `disableMobileSimulatorTools` managed setting does this. When it's set to `true`, Claude's simulator tools in Claude Code Desktop are blocked, while the iOS Simulator pane (in public beta on macOS) stays usable for each developer's own taps.

Developers can't undo it, because the setting can't be overridden from within the app. Their pane shows "Claude's iOS Simulator tools are turned off by your organization." To get Claude's tools back, an administrator has to remove the setting.